A piano teacher on an Ultra plan had Claude make her a Home Screen widget, a small personal panel for her iPad. Later she tries to place it on the screen that shows before she unlocks the device and finds no version of it there.

The fix is another request to Claude. The December 21 update to the Claude changelog entry of December 14, 2026, says: "If a widget doesn't have a Lock Screen version or a control, ask Claude to add one." The Lock Screen version lets the widget appear on the Lock Screen of an iPhone or iPad. The same update describes running a widget's main action from Control Center, a Lock Screen button, or the Action button, and she can ask for a missing control in the same way. These widgets are in beta on iOS 26.4 and later for Pro, Max, and Ultra plans.